# Why a trace doesn't show the picture you sent

A developer sends Claude a Messages API request containing a chart image and a question, then opens the OpenTelemetry trace hoping to view the chart. The span shows just the item's type, and a document would be recorded the same way. No setting was missed in this case. Reducing images and documents to their type is how spans behave in Full content mode, the mode that otherwise includes prompts and responses.